**Q: I've written a driver class for the browser toolset in Python. What's the shortest way to let Claude use it, and who shuts the browser down?**

Open your driver as a context manager and pass the instance in `tools` to the Anthropic Python SDK's beta tool runner. `MyBrowser`, `example_policy` and `backend` are your own code:

```py
from anthropic import Anthropic
from my_browser import MyBrowser, example_policy

with MyBrowser(backend, url_policy=example_policy(["example.com", "iana.org"])) as browser:
    runner = Anthropic().beta.messages.tool_runner(
        model="claude-sonnet-5-6",
        max_tokens=1024,
        tools=[browser],
        messages=[{"role": "user", "content": "Open example.com and tell me the page heading."}],
    )
    for message in runner:
        print(message)
```

Closing the browser is your job, which is why the example uses a `with` block. The runner never closes it, so one `browser_toolset_20260801` driver instance can serve several runs.